**Code that worked yesterday may hold outdated assumptions**

A client may run whatever an idle event lists, learn of calls from webhooks, expect each result right after its call, hold messages at `requires_action`, read failures from `stop_reason` alone, and skip earlier events after a reconnect. Each of these habits can fail once the agent continues working while its tool calls are open. In Claude Managed Agents (beta), that behavior comes with async tools, so go through these assumptions before pointing the client at such a session.